Two merges land seconds apart at a travel-booking company, and both pipeline runs try to publish the itinerary plugin. One succeeds. The other stops on a `409` with no `error_code`, and the developer starts checking the zip for mistakes.

The response is about timing. In the Claude Enterprise Plugins API, a `409` without an `error_code` from `POST /v1/organizations/plugins/{plugin_id}/versions` means that another upload to the same plugin is still in progress, or that a served-version change is. A served-version change is a request that switches which version members receive, such as a rollback.

The right action is to retry shortly. The pipeline should look at `error_code` before it does, because this endpoint also returns `409 skill_name_taken`. That error reports a name clash with an organization skill and calls for renaming the plugin's skill or removing the organization skill in claude.ai.